Sending notifications to Slack or PagerDuty and running SQL against your warehouse are both capabilities that the tool library of the Agent SDK workshop (anthropics/agent-sdk-workshop) lacks. Adding a `send_notification` tool supplies the first, and it is what the Alerting sentry idea requires. Adding a `run_query` tool supplies the second, which is the missing piece for the idea called Data quality monitor.